Mei is tidying a folder of downloaded assets with Claude Code. The command uses `*` to cover every file in the folder, and Claude Code declines to run it. One of the files happens to have a name that matches one of the command's options.

The report reads:

```
not run: a file here has the name of this option
```

Claude Code did not execute the command, and the message itself supplies a fix. The step is to rerun the command with that fix, such as `./*` in place of `*`. In Mei's case the message suggests exactly that change, so she has Claude replace `*` with `./*` and run the command again. The `./*` form is one example, so she reads the fix in the message each time it appears.